**How a Claude Code channel event shows which server sent it**

An event pushed into a Claude Code session by a channel (an MCP server; the feature is in research preview) is labeled with the configured name of the server that sent it. The developer doesn't add this label to the notification's `meta` param, because it is set automatically. It appears as the `source` attribute of the `<channel>` tag. A server configured as `your-channel` can send the TypeScript params below, and the event body is then wrapped by `<channel source="your-channel" severity="high" run_id="1234">`.

```ts
params: {
  content: 'build failed on main: https://ci.example.com/run/1234',
  meta: { severity: 'high', run_id: '1234' },
}
```